The novelty screen in the invention-intake skill of Anthropic's claude-for-legal ip-legal plugin lists four red flags (🔴) that can appear in an invention disclosure's own wording. One is applying a known technique to a new domain, as in "we took gradient boosting and applied it to predicting customer churn." Another is "It's like [existing product] but for [X]" framing. A third is the disclosure itself saying that competitors do something similar, which puts novelty in question. The fourth is describing a feature of an existing public product with minor tuning.